Beyond time-saved numbers, a deputy general counsel wants a sign that her trial group has really taken to the AI tool. Anthropic's adoption roadmap in "Claude for the legal industry" names one: a strong signal that a Claude pilot is working is when champions, the pilot's lead users, start to build their own skills, meaning reusable encoded workflows. The guide illustrates this with a privacy counsel who has been running a DPIA (data protection impact assessment) workflow by hand. She turns it into a skill with the firm's template and approval flow embedded, and the rest of the legal team can begin using that skill immediately. The deputy general counsel can watch for the same pattern among her own champions.